Good news reached Marguerite on Friday: the working group she proposed to the Model Context Protocol (MCP) project has its sponsorship. By Monday her inbox held a dozen messages from people asking to be counted as founding members, and her co-proposer wanted to know what paperwork was left.

Two things follow sponsorship of a new MCP working group. First, the proposers submit a charter, the document that for a working group records, among other things, the decisions the group takes at each level. Second, the WG Lead (the working group's Lead, who provides its operational leadership) approves the initial member list. Marguerite and her co-proposer therefore write and submit the charter, and the dozen requests go to whoever is the WG Lead, because that person decides who appears on the first list.